**Q: New to fastmcp. Is there a short way to describe the form for `ctx.elicit()`, or do I write out a whole schema?**

There is a shorthand: the `response_type` argument. `ctx.elicit()` is fastmcp's call for MCP elicitation, which asks the user for input through a native form during a tool call. As the `build-mcp-server` skill in Anthropic's `mcp-server-dev` plugin documents, `response_type` accepts primitives such as `str` or `bool`, a `list[str]` that becomes an enum, a dataclass, a TypedDict or a Pydantic BaseModel. All of them must be flat.

```python
await ctx.elicit("Pick a color", response_type=["red", "green", "blue"])  # enum
await ctx.elicit("Enter email", response_type=str)                         # string
await ctx.elicit("Confirm?", response_type=bool)                           # boolean

@dataclass
class ContactInfo:
    name: str
    email: str
await ctx.elicit("Contact details", response_type=ContactInfo)             # flat dataclass
```